**Claude asks the user to confirm steps that came from my tool**

*Here's an odd one. My order lookup tool on the Claude API returns the order, and I tack on a line saying to summarize it and offer a refund. Sometimes Claude balks, or checks with the user whether it should follow that line. Why?*

The appended line is the likely cause. You are delivering your own instructions inside the content of the `tool_result`, the block that returns tool output to Claude. Two symptoms point to this problem: Claude refuses to act on the result, or it asks the user to confirm instructions that the result contained.

Claude's training has it treat directions in tool results as potentially untrusted third-party text. Return only the order data from the tool, and move the summarize-and-refund instruction out of the result.